**How should I choose a pilot project for Claude Fable 5? My instinct is something safe that we already know how to do.**

Go the other way and begin at the top of your difficulty range. Anthropic recommends picking a task harder than anything you would have handed to prior models. Then let Claude Fable 5 do three things with it: scope the work, ask you clarifying questions, and carry it out. A backlog item that your team shelved because it seemed too long-running or too ambiguous for earlier models is a good candidate. Claude Fable 5 also performs reliably on straightforward tasks, but testing only on simpler workloads tends to undersell its range. The teams seeing the best outcomes apply it to their hardest unsolved problems.